**Before opening an internal app to outsiders**

Colleagues who sign in with Claude through an organization-only OAuth app might be locked out once the app is opened to other people, unless they are test users, and this can last until Anthropic's approval. Opening the app is nonetheless the way forward for beta connector sign-up in this case. It applies when the **Settings** tab in the Claude Console shows **Who can link** as **Limited to your organization**.